**Q: Opus Growth mentions something called AI Server. I take it that's their own hosting and not a reseller arrangement with another company?**

That's right. The Claude marketplace listing for the Opus Growth plugin describes AI Server as Opus Growth's own website hosting and states directly that it is "not a third-party host". Opus Growth itself runs the servers that hold the sites. It also runs the DNS, the Domain Name System service that points a domain name at those servers. A site hosted on AI Server therefore has both its servers and its DNS operated by the same company that offers the plugin.